A pause in self-hosted Claude Managed Agents stops the sessions that the agent is running. Automatic pause, an option of risk detection, applies one when a check finds three or more high-risk sessions in 24 hours. Because work in progress is halted, the recommended order is to read the findings first, see what risk detection flags for your agents, and only then turn on automatic pause.